**Products**, the step of the Claude for Government organization setup wizard that controls which Claude applications members can sign in to, is marked **Optional** in the wizard's step list. Choices made there are not final. The organization owner can change the same product switches, for example the one for Claude Code, later from the Config page.